**Listing environments with AWS credentials**

Holding an AWS access key ID, secret access key, session token, region and workspace ID in shell variables, a developer can list environments with a SigV4-signed request:

```bash
curl https://aws-external-anthropic.$AWS_REGION.api.aws/v1/environments \
    -H 'anthropic-version: 2026-10-21' \
    -H 'anthropic-beta: managed-agents-2026-04-01' \
    --aws-sigv4 "aws:amz:$AWS_REGION:aws-external-anthropic" \
    --user "$AWS_ACCESS_KEY_ID:$AWS_SECRET_ACCESS_KEY" \
    -H "x-amz-security-token: $AWS_SESSION_TOKEN" \
    -H "anthropic-workspace-id: $ANTHROPIC_AWS_WORKSPACE_ID"
```

The region appears twice, once in the hostname and once in the signing string. No Anthropic API key is used in this command. It is the Claude Platform on AWS form of the beta List Environments method, `GET /v1/environments`.